**Claude 101: length and format**

Claude 101, the Claude Academy course on using Claude for everyday work, consists of 13 lessons. Its listed duration is 2.5 hours. Besides the lessons, the course includes 1 quiz, and it offers a completion badge. A learner who is planning time for Claude 101 can therefore count on two and a half hours for the course.